A `tool_result` block flagged with `is_error` can answer an invalid tool call on the Claude API, which keeps the conversation going. Name the problem in `content`, and Claude can call the tool a second time with the missing information supplied. This is an alternative to retrying the request with more-detailed tool `description` values.

```json
{
  "type": "tool_result",
  "tool_use_id": "toolu_01A09q90qw90lq917835lq9",
  "content": "Error: Missing required 'location' parameter",
  "is_error": true
}
```